**Q: For an admin page showing what the agent currently remembers in one entry, do I need to dig through version history to find the newest text?**

No. With Claude Managed Agents memory stores (beta), `GET /v1/memory_stores/{memory_store_id}/memories/{memory_id}` returns that memory's full content, and what it returns is always the latest version. In Python, where `mem` is the memory and `store` is its store:

```python
current = client.beta.memory_stores.memories.retrieve(
    mem.id,
    memory_store_id=store.id,
)
print(current.content)
```

Version history answers a different question. Every change to a memory is recorded as a memory version, and the memory version endpoints expose whatever history is still retained. Turn to them when the page needs earlier text, and use retrieve for the present state.